Helen is helping sell a family-owned packaging company. Several potential buyers need to go through its documents, and she has to set up a place for the files, let each party in, and work out which of them is paying the closest attention.

M&A and due diligence is one of the workflows that the DocSend connector for Claude is listed as supporting. The connector links Dropbox DocSend to Claude and takes requests in natural language. For this kind of work, its marketplace listing covers creating and managing data rooms, adding content, granting or updating access, creating secure links, reviewing buyer activity, and identifying the most engaged parties.

Helen could ask Claude to create a data room and add content to it, then to create secure links for the buyers. Later she could ask it to review buyer activity and identify which parties are most engaged.